Per-message effort on the Claude API lets an application change effort between user turns while keeping the cached prefix. It may not combine with the settings that turn off thinking or turn off up-front thinking. An application that already varies effort by turn should check the per-message effort documentation, which says which combinations are allowed, before adding either thinking setting on its Claude model.